In week seven a student is reassigned to an unfamiliar debt case and has a client call that afternoon. Her supervisor, meanwhile, wants a short overview of where communication on the case stands.

Two modes of `/client-comms-log`, a skill in Anthropic's legal-clinic plugin (Claude for Law School Clinics), cover these needs:

```
/client-comms-log [case-id] --read
/client-comms-log [case-id] --summary
```

The `--read` mode prints the most recent N entries, 5 by default, and is useful when picking up a case mid-semester or before a client call. The `--summary` mode produces one paragraph covering the most recent contact, total entries, the common medium, any open action items on the student side, and any unanswered communications. That summary also feeds two other skills in the plugin, `/semester-handoff` and `/status`.